A late export arrived after the morning run, so a production analyst ran the daily summary a second time. Now he worries that the trend will show the same day twice.

It won't. In the claude-for-manufacturing plugin, the morning plant pulse stores each day's figures as a pulse day record, and every record has a required `record_key` of the form `<site>_<YYYY-MM-DD>`:

```yaml
record_key: Fairview_2026-08-31
site: Fairview
production_day: 2026-08-31
```

That string is the `ArtifactData` document key in `pulse_days`. Because it is built from the site and the date, a second run for the same site and day arrives at the same key, and a re-run for the same day overwrites the record. The analyst ends up with one record for that day, holding the figures from his second run.